Where should a streaming switch live in a tool definition? A developer making a songbook app, in which Claude saves lyric and chord sheets as files, first tucked it in beside `path` and `contents` as though it were an argument.

In the Claude API, `eager_input_streaming` sits at the top level of the tool, next to `name` and `description` and outside `input_schema`:

```json
{
  "name": "write_file",
  "description": "Write text to a file",
  "eager_input_streaming": true,
  "input_schema": {
    "type": "object",
    "properties": {
      "path": {"type": "string"},
      "contents": {"type": "string", "description": "Full file contents"}
    },
    "required": ["path", "contents"]
  }
}
```

On a streamed request, the `contents` text then arrives as it is generated instead of after buffering and validation. The songbook app has to be ready for invalid JSON, since the validation guarantee is given up.